**Plugin confirmation prompt in Claude Desktop on 3P**

The confirmation prompt in Claude Desktop on third-party (3P) asks whether to continue each time a user, in the app, installs, uploads, or turns on a plugin that the organization didn't provide. It exists because such a plugin may run code on the device. The prompt doesn't appear when a session starts, when a plugin updates, or for a plugin that is already on. In Claude Desktop 20.10192.0 or later, it is also skipped for plugins that start nothing on the device by themselves.